# How to update tool configuration for Claude Fable 5.2

Tool settings that Claude Fable 5 accepts on the Messages API can return a 400 error on `claude-fable-5-2`. Work through these steps before switching.

**1. Stop forcing tool calls.** The `tool_choice` parameter governs whether Claude must call a tool. Both forced forms, `any` and `tool`, are rejected by Claude Fable 5.2. In Python:

```python
tool_choice = {"type": "any"}   # Before: forced
tool_choice = {"type": "auto"}  # After
```

Add an explicit instruction naming the tool, and set `strict: true` on the tool so the call matches your schema. Ordinarily the instruction belongs in the `user` turn. When the application requires the call, send it as a mid-conversation `role: "system"` message, on platforms offering those messages. If forcing served only to obtain schema-valid JSON, switch to JSON outputs.

**2. Check for customer-managed encryption keys.** Organizations that use them have neither strict tool use nor JSON outputs on Claude Fable 5.2. In that case, stay on `auto` with the instruction, omit `strict`, and validate tool input in your code.

**3. Replace the computer use tool.** Amazon Bedrock is the only platform where Claude Fable 5.2 doesn't return a 400 error for `computer_20251124`. Everywhere else, declare `computer_toolset_20260801` and adapt the agent loop to the toolset.

**4. Move the advisor along with the executor.** The beta advisor tool pairs the model running the request (the executor) with a second model (the advisor). A Claude Fable 5.2 executor takes only `claude-fable-5-2` or `claude-mythos-5-2` as the advisor's `model`. Advisors that worked under a Claude Fable 5 executor, such as Claude Fable 5 and Claude Opus 5.5, now produce a 400 error.